**Right now I poll a Claude Managed Agents session for events in a loop. Can the server push them, and would I send my replies over that same connection?**

It can push them: StreamEvents delivers a session's events over SSE (server-sent events) and is the alternative to polling ListEvents. Your replies go through a separate call, SendEvents, which carries user messages and tool results to the session.

```
GET  /v1/sessions/{session_id}/events/stream   StreamEvents
GET  /v1/sessions/{session_id}/events          ListEvents (paginated)
POST /v1/sessions/{session_id}/events          SendEvents
```

Python and TypeScript expose these as `client.beta.sessions.events.stream`, `list` and `send`. In Go the streaming method is `client.Beta.Sessions.Events.StreamEvents`, not `Stream`. All three routes require the beta header `anthropic-beta: managed-agents-2026-04-01`.